**So if the same close-out wording shows up on several machines, the breakdown-diagnosis skill just throws it away, correct?**

Not quite. In the breakdown-diagnosis skill of Anthropic's Claude for Manufacturing plugin, the treatment depends on which machines are involved. Close-out text (a technician's note on a finished work order) that is shared across different makes is still shown, with the label "same text on N assets — not specific to this machine", but it is never cited as evidence for the failed asset. An example is "Spindle noise reported. Could not reproduce. Monitored." appearing on five machines of three makes on one day. When the same failure appears on sibling machines of the same model, it is cited, as a fleet pattern.